Self-serve Claude Enterprise plans accept three payment methods: credit card, debit card and ACH bank transfer. The method can be switched at any time in Organization settings > Billing. Those allowed to make the switch are Owners, Primary Owners, and custom roles with the Billing permission set to "Can manage".